**Finding out what a Claude moderation filter flags most**

A team operating a Claude-powered comment filter may want to know what kinds of posts are being caught and where the system could be better. The way to answer is to record the types of content that get flagged and look at them over time. Trends show up in that record, and so do potential areas for improvement. Among Anthropic's best practices for using Claude content moderation in production, this habit is listed as "Analyze moderated content."